Thread isolation in a Claude Managed Agents (beta) multiagent session applies to conversation history, not to files. A thread is the event stream in which one agent runs, with its own history, model, system prompt and tools. All threads work in one container and see one filesystem. Nothing the lead agent (the coordinator) discussed earlier reaches a subagent, so each task that the lead delegates has to name the paths to read from and the paths to write to.